Listing a secondhand book on several marketplaces means typing the same details into each seller form, attaching a cover photo, and saving a shipping label. A used-book shop's developer has separate homemade helpers for every one of those chores.

The browser use tool (`browser_toolset_20260801`) launched on August 19, 2026, as a client toolset for driving a browser that the developer's application hosts. On top of screenshot-and-click control, it added five capabilities that map onto the shop's chores:

- element references, for addressing items on the page
- form input, for the seller forms
- tab management, for several marketplaces
- download reporting, for the labels
- file upload, for the cover photos

File upload was opt-in, so the developer has to enable it before photos can be attached. The launch covered Claude Fable 5, Claude Mythos 5, Claude Opus 5, Claude Sonnet 5, and Claude Opus 4.8 on the Claude API.